**Does it matter which Claude model I pick if I want zero data retention along with thinking between tool calls? I figured eligibility was purely per feature.**

The model can matter. At the feature level the answer is positive: interleaved thinking, in which Claude reasons over a tool result before it makes another call or answers, is eligible for zero data retention on the `/v1/messages` endpoint. A workload that needs zero data retention can therefore use it there.

Eligibility comes with a condition tied to models, though. Restrictions apply to Covered Models, so feature-level eligibility doesn't settle the question for every model. Find out whether the model you plan to call is one of the Covered Models, and if it is, review the restrictions that apply to it.